**Aaron Li on onboarding with Claude Code**

Aaron Li, a Staff Engineer at Money Forward, said that "Claude Code's agentic capability transformed onboarding from frustration to enjoyment." Li put the change in developer onboarding time this way: "What used to take a week now takes a day." In Anthropic's case study, Li added that the company had saved countless hours for existing team members, who used to be pulled from other work to help someone get their environment running.